In an `agent_with_overrides` object, which changes agent settings for one Claude Managed Agents session (beta), omitting a field and nulling it mean different things. An omitted field is inherited from the agent version that the session references. A field set to `null`, or to an empty array for a list field, is cleared for the session. For `system` and `skills`, clearing has no exceptions, whereas `model`, `tools`, and `mcp_servers` each have one.